Skipping a hook when its plugin has not been configured takes one file test in bash:

```bash
if [[ ! -f ".claude/my-plugin.local.md" ]]; then
  exit 0  # Not configured, skip hook
fi
```

The condition is true when the settings file does not exist, so the script ends with `exit 0` before it tries to read any settings. When the file is there, the Claude Code plugin hook goes on to read it. This check opens the hook example for `.claude/<plugin-name>.local.md` files in the plugin-settings skill of the plugin-dev toolkit.